Three jobs in the dark factory for Datadog's Kafka-comparable streaming service Helix, where agents keep working without humans on the virtual factory floor, fall to one system. Managed agents have a control plane for their sessions, roles, work queues and lifecycle. Agents have a tool-builder layer for connecting SDLC tooling (Git, CI, deployment) by way of small apps. Helix has a control API, which is the lifecycle surface around the data plane that exercises the workload. Anthropic's July 2026 article assigns all three roles to Temper, Datadog's verified, policy-driven runtime for agents.